Fast recall of rules is what the bar exam and most law school exams reward, according to one skill in the anthropics/claude-for-legal repository. An outline, in its view, does the work of synthesis, while memorization is a job for cards. So it turns an outline, class notes or casebook excerpts into cards, spaces the drills lightly, and records which material the student has retained and which has not stuck. This is the flashcards skill in the law-student plugin.